Bug triage at a game studio is handled by a Ruby agent that gives Claude Opus 5.6 tools for reading logs and searching old tickets. The developer wants to state a token allowance for the job and has so far only written a plea for brevity into the prompt.

Task budgets, a beta feature of the Claude API, let the request carry that allowance as a number. In the Anthropic Ruby SDK the budget goes inside `output_config` as `task_budget`, with `type: :tokens` and a `total`. The request also names the beta `task-budgets-2026-03-13`. Because `betas:` is valid only on `client.beta` methods, the call is `client.beta.messages.create`.

```ruby
response = client.beta.messages.create(
  model: :"claude-opus-5-6",
  max_tokens: 16000,
  output_config: { task_budget: { type: :tokens, total: 64_000 } },
  tools: [...],
  messages: [...],
  betas: ["task-budgets-2026-03-13"]
)
```

This example sets a budget of 64,000 tokens, with `max_tokens` still given separately.